Looking in the Claude Code terminal CLI, the VS Code extension, or the JetBrains plugin for a conversation where Claude starts and tracks threads for you won't succeed, because none of the three offers it. With a Claude account, open claude.ai/code, the desktop app, or the Claude mobile app instead. Those surfaces carry Projects, a public beta for Pro, Max, Ultra, Team, and Enterprise plans.